# Design note: where Agent Skills eval files live

Evaluating an Agent Skill involves two directories. The skill directory holds the test definitions, and a neighboring workspace directory holds the results. For a skill in `csv-analyzer/`, that workspace would be `csv-analyzer-workspace/`.

**Definitions.** The test cases sit in `evals/evals.json` within the skill directory, which also contains `SKILL.md`. That file names the skill in `skill_name` and lists the cases in an `evals` array, where each object has an `id`, a `prompt`, an `expected_output` and `files`.

**Results.** The workspace is divided first by iteration, then by test case, then by run. A complete pass through the eval loop is stored in `iteration-N/`. Each test case has an eval directory under it, for example `eval-top-months-chart/` or `eval-clean-missing-emails/`. Each of those splits into `with_skill/` and `without_skill/`, matching the run that used the skill and the baseline run that did not.

| Item | Location | Contents |
|---|---|---|
| `outputs/` | each `with_skill/` and `without_skill/` | files produced by the run |
| `timing.json` | each `with_skill/` and `without_skill/` | tokens and duration |
| `grading.json` | each `with_skill/` and `without_skill/` | results of assertions, the pass/fail checks on the output |
| `benchmark.json` | directly in `iteration-N/` | aggregated statistics |

A two-case iteration thus has four `timing.json` files, four `grading.json` files and a single `benchmark.json`.

**Authorship.** The main file written by hand is `evals/evals.json`. The three other JSON files, `grading.json`, `timing.json` and `benchmark.json`, come into being during the eval process. The agent may produce them, scripts may produce them, or the skill author may write them.